The Synapse.org plugin, listed in the Claude marketplace for search and metadata work on Synapse scientific data, provides five tools. Four of them begin with `get_entity`: `get_entity` itself, `get_entity_annotations`, `get_entity_provenance` and `get_entity_children`. The fifth tool is `search_synapse`. The full list, in the order shown on the listing, is:

```
get_entity
get_entity_annotations
get_entity_provenance
get_entity_children
search_synapse
```